**Can the old bucket be deleted once the new one is saved?**

Not yet. Records written before the change still depend on the earlier bucket and the earlier encryption key, and Anthropic needs both for that stored data. A platform (a company serving Claude to its own customers from a Google Cloud project) therefore leaves a superseded bucket or key operational up to its expiry. This is a warning attached to replacement in Enterprise Frontier Safeguards (EFS), in beta, on Claude Models on Google Cloud (Google managed).